Maia, Matillion's Claude-powered AI assistant, was built to address data engineering as a bottleneck. Anthropic's Matillion case study says executives requesting dashboards and analysts needing new data sources often wait weeks or months for simple requests. The case study also said generative AI adoption was increasing the load, because data teams must build pipelines that feed AI processes while handling the flood of data those systems generate.